Knowing where large language models are capable and where they fall short is the goal of one 3.5-hour course in Claude Academy. Across 13 lessons and a single quiz, it works through five subjects: next-token prediction, knowledge, working memory, steerability and context limits. Learners find it under the title "AI capabilities and limitations".